A solo developer building a tutoring app copies a request from a reference file, runs it, and gets an error about an unknown field name. She wonders whether to trust the file or the website.

The file is `cma-api.md`, part of the launch-your-agent skill for Claude Code in the GitHub repository anthropics/launch-your-agent. It collects command shapes for the Claude Managed Agents (CMA) API. Its content was drawn from platform.claude.com/docs/en/managed-agents/* as read on 2026-06-14 and refreshed against the live docs on 2026-09-21. The shapes added in that refresh came from the docs and had not been run yet.

For her case, the file gives its own rule: when a call fails on a field name, the "live docs win". She checks the current documentation, adapts the request, and retries once.